**Troubleshooting Claude's voice mode**

Voice mode is the spoken conversation feature in Claude Mobile, Claude Desktop and the web app.

**Claude started answering before I finished.**
In hands-free mode, the default, Claude listens all the time and replies when it detects the end of a thought. Begin speaking again and Claude will stop and listen. This mode works best somewhere quiet.

**Background noise gets mixed up with my voice.**
Switch to push-to-talk mode, where you hold a button while talking and release it afterward. It is the more reliable choice on a busy street, in a crowded room or when others are talking close by.

**Voice mode stays on in the browser or Claude Desktop.**
This is expected. After you turn it on in a new chat with the sound wave symbol in the lower right corner, your speech fills the chat input automatically, and voice mode continues until you click "Stop" in that same corner.

**Claude Fable isn't offered.**
Claude Fable is not currently available in voice mode. Otherwise voice mode can use the same Claude models as text chat, according to your plan.

**I can't select a model generation.**
Voice mode opens with the model you last used in text chat, for example Sonnet, Opus or Haiku, and switches automatically to the latest generation of it. The model selector lets you change models mid-conversation, but it has you choose a model without a specific generation.

**The effort level doesn't match my text chat.**
Voice mode can use a different effort level from the one picked in text chat. Open the model selector while in voice mode, and if effort appears there, change it.